**Q: Can Claude work with Salesforce?**

Yes. Anthropic offers a plugin named Salesforce in Claude, which it announced under the title "Bringing Salesforce into Claude." The plugin is meant for sellers, and Anthropic lists four things they can do with it. They can research companies, prepare for calls, review their pipeline, and draft CRM updates, meaning changes to records in the customer relationship management system. Anthropic's word for that last task is "draft," so the stated capability is producing draft updates. A seller using Salesforce in Claude might research a company before a call, use the plugin to prepare for the conversation, and then draft the CRM update afterward.